A tooling engineer wants to log each time project instructions reach Claude, tell which helper agent triggered an event, and show the current branch copy in the status bar. Claude Code 2.1.69 extended hooks for all three. The `InstructionsLoaded` hook event fires when CLAUDE.md or `.claude/rules/*.md` files are loaded into context, which covers her logging. Hook events gained two fields: `agent_id`, present for subagents, and `agent_type`, present for subagents and for sessions run with `--agent`. For the status bar, status line hook commands receive a `worktree` field holding the name, path, branch and original repo directory. That field appears when running in a `--worktree` session.